Sixty functions sit in the shared code behind a wedding planning service, covering guest lists, florists, invoices, seating charts and more. The developer sends all sixty with every Claude API request on the theory that extra options cost nothing, including in the small widget where guests merely reply to invitations. That widget now sometimes reaches for a vendor function.

Extra tools do carry a risk: too many of them can confuse the model. The recommended practice for tool use on the Claude API is to limit the tool count and keep the set focused.

For the invitation widget, that means listing what a guest actually does there, such as confirming attendance, choosing a meal and adding a companion, and including only those tool definitions in its requests. The florist and invoice tools stay out of that widget and belong with the planner-facing screens that need them.